The legal-builder-hub cold-start interview, from Anthropic's anthropics/claude-for-legal repository, saves its results to a configuration file and creates parent directories where they are missing:

```
~/.claude/plugins/config/claude-for-legal/legal-builder-hub/CLAUDE.md
```

The file holds `## Who's using this`, `## Available integrations`, the practice profile and the list of installed skills. For the layout of headings, Claude is told to use the template at `${CLAUDE_PLUGIN_ROOT}/CLAUDE.md` as the scaffold.